A user who wants Claude to read the transcripts, AI notes, summaries and highlights of recorded meetings can do so through a connector in the Claude marketplace. Both the user's own calls and those shared across the team and company are covered. What Claude receives is read access, and it applies to content that was already captured by the meeting recorder. The connector in question is the one for tl;dv, an AI notetaker.